**Reply to a product manager who wants users to watch Claude reason**

Hi Dana,

You asked three things about the research assistant, which runs on the Claude API with Claude Sonnet 5.5 and calls our search tools.

**Can users see progress before the answer?** Yes. Claude's thinking feature has it work a problem through first and answer afterward, and we choose how much of that work is shown. The pattern that fits your mock-up is streaming thinking summaries: the screen fills with a summary of the thinking as it comes in, and the answer follows. What users read is a summary, so the label should say so. The panel also needs an empty state. Claude decides for each request whether thinking is needed, and a request that only processes tool results may have none.

**Does thinking cost anything?** It does. Thinking tokens are billed, and each API response reports them, so I can chart them from our logs after the first week.

**Would another model drop the repeated charge that finance noticed?** No. One user question can take several requests while Claude calls tools, and together these count as one assistant turn. The reasoning from the turn's earlier requests remains in the context and is billed as input on the later ones. That rule covers every Claude model, so moving from Claude Sonnet 5.5 to Claude Opus 5 or Claude Haiku 5.5 leaves it in place. We can still compare models on other grounds, but this item stays in the estimate for each of them.

Engineering can start on the summary panel this sprint. The panel only displays content. Our loop will keep returning each assistant message to the API whole, with its thinking blocks intact and in order.

Marco